**How an alignment researcher requests free credits from Anthropic**

To be considered for free Claude API credits for AI safety and alignment research, a researcher describes two things to Anthropic: the team and the research topic. Both descriptions go into an online form at https://forms.gle/pZYC8f6qYqSKvRWn9. That form is the application for the External Researcher Access Program, which supports researchers working on safety and alignment topics that Anthropic treats as high priority.